**Q: My prompt is about 700 tokens. I remember prompt caching needing at least 1,024, so is it still too short after I migrate to Claude Fable 5.2?**

It's long enough now. The 1,024-token figure is the minimum cacheable prompt length on Claude Opus 4.8. Claude Fable 5.2 lowers that minimum to 512 tokens, so a 700-token prompt that couldn't be cached on Opus 4.8 can create a cache entry on `claude-fable-5-2`.

The lower threshold requires no code changes. As part of the migration, review your prompts that sit near the minimum: those of 512 tokens or more can create prompt cache entries on Fable 5.2, while shorter ones remain below the cutoff.